**Q: I'd love to make a little pixel pet for my Cardputer now that cwc-makers onboarding is done. I assume every new app means flashing the firmware all over again?**

No, re-flashing isn't needed. After onboarding with the cwc-makers plugin for Claude Code, you ask Claude to build the app you want, and Claude writes the MicroPython and pushes it to the M5Stack Cardputer-Adv without re-flashing. MicroPython is a version of Python for small devices such as this one.

A pixel pet is one of the plugin's own example ideas, along with a magic 8-ball and a weather ticker. The plugin's `/cardputer-buddy` skill covers this stage, iterating on apps after onboarding.